After a term of parent feedback, a school's catering coordinator has a long list of answers to her lunch menu form. She needs to report what parents said last month, with numbers she can stand behind.

The summarise-responses skill in the Paperform plugin for Claude is meant for requests such as "summarise responses". It works in three stages: it finds a form's submissions, filters them, and summarises what respondents said. Date is the example filter given in the plugin's listing, which suits her wish to look at a single month.

On the numbers, the listing states that counts are taken only from the data. A figure for how many parents mentioned a dish is therefore meant to come from the submissions themselves. She names the form, gives the date range and asks for the summary.